**An older Claude Code log from a Windows machine has the message below. Current installs word it differently. Same error?**

```text
blocking because Git Bash wasn't found and this hook doesn't set "shell" to "powershell", so only exit code 0 or 2 counts as its verdict.
```

Yes, that was the wording before Claude Code v2.1.309. The message now reads:

```text
blocking because Git Bash wasn't found, so only exit code 0 or 2 counts as this hook's verdict.
```

It appears on Windows without Git Bash when a command hook on `PreToolUse`, `PermissionRequest`, or `PreSkillShellCommand` failed or timed out and blocked a tool call or injected command. The debug log is the place to find out why the hook failed.